**The Malwarebytes Plugin for Claude**

The Claude marketplace lists a plugin named Malwarebytes under the tagline "Check links, phones, and emails for scams." Its purpose is verification. A user can take a link, an email, a phone number or a domain and check it against Malwarebytes threat intelligence directly from Claude.

According to the listing, the plugin returns three kinds of information: instant scam verdicts, domain ownership details and risk levels. The listing also names three things that these results cover, which are unknown callers, shortened URLs and suspicious messages. Timing is part of the description as well, since the results are meant to arrive before the user clicks, calls or replies.

The plugin provides six tools, and every tool name begins with the prefix `reputation-`:

- `reputation-check_link`
- `reputation-check_phone`
- `reputation-check_email`
- `reputation-whois`
- `reputation-report`
- `reputation-scan_all`

Three of the six names share the pattern `check_` followed by a type of item, and those three types match the tagline in the same order: links, phones and emails. The remaining three names end in `whois`, `report` and `scan_all`. After the hyphen that closes the prefix, names made of two words join them with an underscore, as in `reputation-check_phone` and `reputation-scan_all`.